**Q: I asked Claude to create a skill and it started asking me questions instead of building it. How much detail does it want?**

Those questions are a normal step in creating a skill through conversation with Claude. A skill is a playbook of your workflow, so Claude asks about how you work. Expect questions about concrete usage, such as "Can you give examples of when you'd use this skill?", and questions about your process, such as "What makes output good for this type of work?"

As for depth, picture someone capable but unfamiliar with your work. Give enough detail that this person could follow your approach from your answers.